**Is there any way for an agent on Claude Managed Agents to get better over time from its own history?**

Yes. On May 6, 2026, Anthropic's Claude changelog announced a feature called dreaming for Claude Managed Agents, released as a research preview for API accounts. Anthropic describes it as a way for developers to build agents that improve themselves. Dreaming works by going back over an agent's past sessions and its saved memory, removing duplicates and outdated notes, and finding patterns that help the agent improve. At the time of that announcement, developers had to request access before they could use it.